**Q: I'm an experienced designer, new to Claude Design. Our real button component is on the artboard and I want it to look different for this concept. What's the right way to change it?**

Ask Claude to make the change. In Claude Design, your product's real components appear on the artboard (the area of the canvas that holds a screen) exactly as they are in your code, and asking Claude is how you change one.

Name the component in your request so that Claude knows which one you mean, and describe what should be different. This holds for both ways of matching your product: a design system set up in Claude, or a design requested from a Claude Code session inside the repository.